Delete Workspace Member is a beta organization endpoint of the Claude API that removes one user from one workspace in an organization. The request uses the HTTP `DELETE` method, and the URL path names both the workspace and the user whose membership ends:

```
DELETE /v1/organizations/workspaces/{workspace_id}/members/{user_id}
```

The placeholders `{workspace_id}` and `{user_id}` are replaced with the ID of the Workspace and the ID of the User. A successful call answers with an object of type `"workspace_member_deleted"`.